**Q: I assume moving from Apple's on-device model to Claude means rewriting my session code, my streaming and my tools against some Anthropic-specific Swift API. How much work am I in for?**

That rewrite isn't needed. Claude for Foundation Models, a beta Swift package for Apple's OS 27 betas, conforms Claude to the `LanguageModel` protocol of Apple's Foundation Models framework. Because of that conformance, you drive Claude through `LanguageModelSession`, the same API you use for the on-device model. Calls to `respond(to:)`, streaming, guided generation, and tool calling all work the same way. You create a `ClaudeLanguageModel`, the package's type that represents Claude, and hand it to the session through the `model:` argument.